Building a complete application across multiple sessions requires keeping progress between them. One project on the Claude Agent SDK does this with git and with a feature list that the agent works through incrementally, and it divides the work between two agents, an initializer and a coding agent. Claude Quickstarts, in the anthropics/claude-quickstarts repository on GitHub, offers this pattern as the Autonomous Coding Agent.